**Choosing batch or standard requests in an eval pipeline**

Ask whether anyone is waiting for the answer. A pull request can't merge until its smoke eval (a few quick test cases for a Claude prompt) finishes, so those requests should be standard ones, made in Python with `client.messages.create(...)`. Nobody is held up by the full eval suite, so its answers can arrive later. That makes the full suite a job for the Batch API, called with `client.messages.batches.create(...)`.